# Code review: an incomplete `prompts/list` result

**Change under review:** an MCP (Model Context Protocol) server targeting specification version 2026-07-28 returns this object as the result of `prompts/list`.

```json
{
  "prompts": [
    { "name": "code_review" }
  ]
}
```

**Blocking: three required fields are missing.** `ListPromptsResult` demands `resultType`, `ttlMs`, `cacheScope` and `prompts`, and this object supplies only the last one. Leaving out `_meta` and `nextCursor` is fine because both are optional. Extra keys would be accepted too.

**Blocking: `resultType`.** The author argued that clients default this field to `"complete"`. That rule exists for backward compatibility: a client MUST read an absent `resultType` as `"complete"` when the result comes from a server on an earlier protocol version. Servers that implement 2026-07-28 MUST send the field, which is how the client determines the way to parse the result object.

**Blocking: `cacheScope`.** Please pick `"public"` or `"private"`. The field announces the intended scope of the cached response, in the manner of `Cache-Control: public` versus `Cache-Control: private` in HTTP.

**No change required: the prompt entry.** A `Prompt` with nothing but `name` is valid. The fields `title`, `description`, `arguments`, `icons` and `_meta` are all optional. If this prompt is a template that takes input, list its `PromptArgument` objects under `arguments`, and consider a `description` saying what the prompt provides.

**Suggested revision:**

```json
{
  "resultType": "complete",
  "prompts": [
    {
      "name": "code_review",
      "description": "Asks the LLM to analyze code quality and suggest improvements",
      "arguments": [
        { "name": "code", "description": "The code to review", "required": true }
      ]
    }
  ],
  "ttlMs": 600000,
  "cacheScope": "public"
}
```